**Before I book a meeting with our infrastructure group: whose help will I need from the cloud side to link an account to Anthropic?**

Invite an admin of the cloud account, because that person runs the setup that grants Anthropic verification access while you work in the Verification Portal. The required role depends on the cloud:

- **AWS:** an AWS account admin
- **Google Cloud:** a project owner
- **Microsoft Azure:** a directory admin and a subscription owner

This requirement is separate from your Anthropic role. You still need Admin in the Claude Console, or Owner or Primary Owner on a Claude Team or Claude Enterprise plan, to do the portal side of the link.